**Compaction near 1M tokens and the 10-minute timeout**

Recovery compaction on a very large context could time out at 10 minutes in Claude Code before version 2.1.260. That release, dated September 3, 2026, ended the timeout. It also set the compaction point for Opus and Fable sessions on 1M-context models to shortly before the 1M-token limit. Both fixes were improvements to the feature called auto-compact.